Renaming a CMEK external key config from the command line takes one curl request to the Claude API, with the new name in the JSON body and `$ANTHROPIC_API_KEY` in the `Authorization` header.

```bash
curl https://api.anthropic.com/v1/organizations/external_keys/$EXTERNAL_KEY_ID \
    -H 'Content-Type: application/json' \
    -H 'anthropic-version: 2026-10-21' \
    -H "Authorization: Bearer $ANTHROPIC_API_KEY" \
    -d '{"display_name": "prod-us-key"}'
```

Anything missing from the body keeps its existing value. The request targets the beta Update External Key endpoint, which also accepts `geo` and `provider_config` until a workspace references the config.